Git repository support in self-hosted Claude Managed Agents serves work on code that lives in a repository. One use is reading: the agent reviews the code or answers questions about it. The other is writing: the agent puts its changes on a branch where your team can review them. Files that aren't kept in a repository take another route, which is moving data in and out of the session.